**Q: It seems tidy to start my secret-copying script from the same systemd unit as the Claude Code self-hosted Agent Proxy. Any reason not to? And how quickly does a rotation take effect?**

Don't run it from the proxy's unit. The root script that copies secrets from a secret manager other than AWS Secrets Manager or Google Cloud Secret Manager must be owned by root and run from its own root service. Schedule that service at boot, before the self-hosted Agent Proxy starts, and then on a timer.

The timer decides how stale a value can get. A rotated-out or revoked value can stay in use for up to one interval. It can last longer while fetches keep failing for a reason that means "try again later", such as a timeout, because the script keeps the last file in that case.